**`BetaManagedAgentsUserDefineOutcomeEvent`**

`BetaManagedAgentsUserDefineOutcomeEvent` is the echo of a `user.define_outcome` input event on the Managed Agents session stream in the beta Claude API. The echo carries an `outcome_id`, an identifier that the server generates. The `span.outcome_evaluation_*` events that follow, which report on outcome evaluation cycles, reference this same `outcome_id`.